# Project-level or user-level CLAUDE.md: where does an instruction belong?

Claude Code gets persistent memory from Markdown files named CLAUDE.md. These memory files form a hierarchy based on who they are for: a project-level file shared with a team, and a user-level file for one person. Before writing down an instruction, decide who should be affected by it.

| Question | Project-level CLAUDE.md | User-level CLAUDE.md |
|---|---|---|
| Where does it live? | The root directory of the project | Your configuration folder |
| Who is it for? | The team | Just you |
| What does it cover? | That project | All of your projects |

**Choose the project-level file when teammates should benefit.** A statement that the app uses Drizzle ORM, or that tests run with `pnpm test`, is true for everyone who works on the codebase. The project-level CLAUDE.md can and should be committed to version control, which is how the rest of the team gets the benefit of it.

**Choose the user-level file for personal preferences.** It applies across every project you work on and it is yours alone, so a preference written there follows you from one codebase to the next without being shared with colleagues.

Two questions settle most cases. Is the instruction something the whole team should work by on this codebase? Then it goes in the CLAUDE.md in the project's root directory, and the change gets committed. Is it about how you personally like to work, whatever the project? Then it goes in the CLAUDE.md in your configuration folder.